**`Claude resuming /loop wakeup` and `/steward --tend`**

`Claude resuming /loop wakeup` and `/steward --tend` are entries that Claude Code puts in your session on its own. They appear when Claude checks the pull request during a watch, the ongoing work that follows `/ship`'s review or that `/steward` starts on a pull request that's already open. They call for no action, and you can keep working as you are.